**Claude's first answer was mediocre. Doesn't that mean it can't do the task and I should move on?**

Not necessarily. Lesson 15 of Claude Academy's AI Fluency for Scientists (beta), a 5-minute lesson titled "Treat the first output as a draft", teaches iteration as a key AI fluency skill. Start from the assumption that whatever an AI such as Claude returns first is a draft. Then give it feedback to improve the work, the same way you would respond to a colleague. The lesson practices this on a list of five experiments, using vague feedback, specific feedback, and feedback from the viewpoint of an expert in another field.